A Word document, Excel workbook, PowerPoint presentation, or PDF uploaded under Claude Enterprise Inference hooks can have its labels reported without the file being forwarded to the AI security server. That works because Anthropic itself inspects the bytes of the upload, regardless of whether **Send file content** is turned on. What it looks for in those four formats are Microsoft Purview Information Protection labels, and the reading is part of file checks, which are in beta.